**Do the two models in Claude's advisor tool share their reasoning with each other?**

*I pictured them reading each other's thinking, like two engineers at one whiteboard.*

That picture doesn't hold in either direction for the advisor tool (beta).

From executor to advisor: the executor is the model doing the task, and you can't rely on the advisor seeing its thinking blocks. A plan that appears only in thinking might not reach the advisor. The executor's text so far in the turn, by contrast, is part of the transcript that the advisor reads.

From advisor to executor: only the advice text crosses over. The advisor's own thinking is not passed along, so the executor works from the guidance itself and not from the reasoning behind it.